**We repaired the memory-store mount on our self-hosted worker, but the session hasn't moved. Do I have to start over with a new one?**

Send `user.interrupt` to the existing session, and the work is re-queued. When a self-hosted worker for Claude Managed Agents fails its claimed work item, the session sits idle with `requires_action` and has no tool call for you to answer. Recovery takes three steps in order: surface the problem, fix the worker host, then interrupt. You've fixed the host, so the interrupt is what's left. With the TypeScript SDK:

```ts
await client.beta.sessions.events.send(session.id, {
  events: [{ type: 'user.interrupt' }],
})
```

This recovery is for the case with no pending call. If a tool confirmation or a custom tool result is outstanding, answer that instead.